A logistics startup extracts shipment numbers and weights from a large daily stream of freight notices, then compares each result with its own order database. The developer is unsure which Claude model to start with and is tempted to pick the strongest one for safety.

The newest models in Anthropic's cost measurements, ordered from lowest to highest cost and capability, are:

1. Claude Haiku 5.5
2. Claude Sonnet 5.5
3. Claude Opus 5.5
4. Claude Fable 5.2, the frontier model

For high-volume work with outputs that can be checked, try Claude Haiku 5.5 first. The freight job meets both conditions: volume is high, and the database comparison shows when an extraction is wrong. The most capable model can be too expensive at scale, while the least expensive can fall short on quality, so the startup's own check tells it whether Claude Haiku 5.5 is good enough here.